A travel gear review site uses Claude to research products before editors write buying guides. The current prompt says only "research lightweight tents," and the reports vary in scope and sometimes repeat a weight figure taken from a single shop listing.

Claude's latest models can find and synthesize information across multiple sources, and Anthropic recommends two prompt practices to get the best results. The first is clear success criteria: state what a successful answer to the research question looks like. The second is source verification: ask Claude to confirm information across multiple sources.

The developer could rewrite the request along these lines:

```text
Research two-person tents under 1.5 kg. A successful answer lists five models with weight, price and season rating. Verify each figure across multiple sources.
```

The criteria define when the work is complete, and the last sentence asks for cross-checking.